**The Safari Develop menu (gate 2)**

The Safari Develop menu is the second of three gates, or required settings, that the debug command of Anthropic's `claude-for-msft-365-install` plugin lists for inspecting the Claude Office add-in on macOS. It is enabled inside Safari: open Safari → Settings → Advanced and check *Show features for web developers*. The other two gates are Office developer extras (gate 1) and the macOS Developer Tools allowlist (gate 3, Sonoma and later).